**Q: I'm assuming a trust account counts as taxable when the Claude for Financial Advisors rebalance review sorts custodian accounts. Is that right, and what happens with an odd registration?**

Yes, that's right. The plugin's `portfolio-rebalance-review` skill reads tax status from each account's registration type, meaning how the account is titled at the custodian. Individual, joint and trust registrations are taxable. An IRA, rollover IRA, Roth IRA, 401(k) or other retirement registration is tax-advantaged. When a registration says neither, the account's tax status stays unknown, and the skill tells Claude to say so to the advisor.